The plant controller at a foundry can get nothing out of an old system except files that IT saves on a timer, and he wonders what relying on them would mean. In the access ladder of the `custom-connector` skill, part of Anthropic's Claude for Manufacturing plugin, this arrangement is Tier 7, the scheduled export contract. Its data is exactly as fresh as the export cadence, so a nightly CSV is refreshed once a night. The build cost is low, and the customer's own IT maintains it. There are two catches to accept: it is not real-time, and it can silently stop running. To set it up, the skill produces a complete export specification, and the customer's IT builds the scheduled export from it. Tier 7 is also the rung that the ladder prefers over Tiers 5 and 6 for bulk or historical data.